Typing quickly, a business journalist enters some company names in lowercase and leaves the punctuation out of others. She wants to know which shortcuts will break her lookup. The funding-digest skill in the S&P Global plugin describes how S&P Global resolves identifiers, meaning how it matches a typed name to a legal entity. Case does not matter: "openai" is treated the same as "OpenAI". Spelling and punctuation do matter, so "Character AI" may fail where "Character.ai" succeeds. When in doubt, the skill says to use the `company_id` instead of the name, a value in a form like `C_1829047235`, which it describes as guaranteed to resolve. Her lowercase entries are safe, while a dropped period could make a name fail.